Four phrases are flagged for removal from an avatar-edit prompt before it goes to `nano-banana-2`: "photo-realistic", "high-resolution", "professional" and "studio quality". The concern is that they push the model to regenerate the picture rather than edit the creator's selfie in place. Claude is told to catch them by reading its prompt again just before submission. This pre-submit check for UGC (user-generated content) edits, and the claim behind it, come from the QuickDesign skill in the anthropics/claude-plugins-community repository.